Before a proposed change to Model Context Protocol (MCP) governance can go to a recorded vote, at least five days must be allowed for comments. The number was picked with two goals in view: leaving room for at least one meeting cycle and keeping decisions timely. Longer options, such as 30 days, were considered excessive. The five-day minimum is specified in SEP-2085, "Governance Succession and Amendment Procedures," a Process SEP created 2025-12-05 and now preserved in Final status as a historical record.